Consensus earnings per share, consensus revenue and the direction of estimate revisions over the last 90 days are what Claude is told to note about expectations for a company's upcoming quarter. They come from the Kensho Grounding search "[TICKER] earnings estimates consensus EPS revenue upcoming quarter", where [TICKER] stands for the company being previewed. It is the first of five Phase 4 queries in `earnings-preview-single`, a skill of the partner-built S&P Global plugin in the anthropics/financial-services GitHub repository.